SEP sponsorship under SEP-3398 (accepted on 2026-10-14) rests with a group: each SEP, or Model Context Protocol (MCP) proposal, is sponsored by a Working Group or by the Core Maintainer group. Development of proposals continues all year. Review by the Core Maintainers is scheduled, however, and SEPs of every type use the same Core Maintainer review window in the release cycle.